**Q: Is parallel-decide just another name for the long research reports in the Parallel plugin for Claude?**

No. The `parallel-decide` skill in the Parallel plugin for Claude provides CLI-backed decisions grounded in current web evidence, where CLI refers to the Parallel command-line tool. Its description says to use it when the user asks for one of three answer types:

- a yes/no probability
- a choice among named options
- a score on an ordered scale

A question about whether it will rain is the kind of example the description gives. Comprehensive reports belong to a separate skill, `parallel-deep-research`, which is reserved for explicit requests such as "deep research" or "comprehensive report".